Without an AWS account of her own, Elena, a consultant preparing a client recommendation, still wants hands-on time with a Kubernetes platform before she writes about it. The platform is Eksplane, built on AWS/EKS, and the Eksplane plugin in the Claude marketplace has a `try-it` skill that removes the account requirement. It runs the whole platform together with a sample shop on a single Linux machine or in a GitHub Codespace, and she can then practise on it. The skill is aimed at people who want to try, demo, evaluate or sandbox Eksplane. Elena has no spare Linux machine, so she chooses a Codespace.